A public library's cleanup agent fixes duplicate catalog records through a long chain of Claude calls. To keep it from wandering, the developer adds up tokens after each turn and pastes a line such as "please wrap up soon" into the next prompt.

Task budgets, a feature of the Claude Messages API, address this need directly. An agentic loop is the repeated cycle of requests an agent makes while finishing one job, and a task budget is a token allowance covering that entire loop. It is set with `output_config.task_budget`. That scope distinguishes it from `max_tokens`, which is sent with each request and limits that response.

A task budget is advisory, so it should not be treated as an enforced ceiling. If the library's agent must halt at an exact total, the developer can keep summing `usage.input_tokens` and `usage.output_tokens` and end the loop in code.